People who could not attend Anthropic's 11 June 2026 event in Tokyo were offered recordings but no live broadcast. Anthropic said that sessions would be recorded and made publicly available once the event was over, and it stated plainly that there would be no livestream. The event covered by this arrangement was Code with Claude: Extended.